Configuring something by sight, watching a preview update live, and leaving with a prompt to copy is the experience that an interactive HTML playground offers. Each such explorer fits in one self-contained file. In Anthropic's GitHub repository claude-plugins-official, the plugin that builds these explorers is the Playground plugin, whose folder is plugins/playground.